Tool pairings on Claude Platform join Anthropic-provided tools that cover complementary stages of a workflow: one gathers or discovers, and another processes or acts. Web search + code execution serves research agents, text editor + bash serves coding agents, and web search + web fetch finds pages and then retrieves the relevant ones. These combinations are starting points, not prescriptions, and a developer can mix them to fit the task.